**`MemoryVersions.List` for Bedrock memory stores (Anthropic Go SDK, beta)**

`client.Beta.Bedrock.MemoryStores.MemoryVersions.List` lists the memory versions of a Bedrock memory store. The Anthropic Go SDK maps this beta method to `GET /v1/memory_stores/{memory_store_id}/memory_versions`. It takes a context, the store ID string and an `anthropic.BetaBedrockMemoryStoreMemoryVersionListParams`. Results are cursor-paginated and come back as a `*pagination.PageCursor` of `anthropic.BetaManagedAgentsBedrockMemoryVersion`, plus an `error`.

```go
client.Beta.Bedrock.MemoryStores.MemoryVersions.List(
    ctx context.Context,
    memoryStoreID string,
    params anthropic.BetaBedrockMemoryStoreMemoryVersionListParams,
) (*pagination.PageCursor[anthropic.BetaManagedAgentsBedrockMemoryVersion], error)
```